A university's administrative services division plans to bring staff onto Claude Cowork in waves: admissions first, then facilities, then the finance office. The coordinator's first idea was a single all-hands demo, but that leaves later groups with a faded memory and nowhere to ask questions.

What she needs is an enablement program. For Cowork, this is a plan that puts three kinds of support in sequence for each cohort of users: training, office hours, and self-serve resources. Each of her three waves counts as a cohort, so admissions, facilities, and finance would each get their own ordered run of that support.

Claude Academy covers this on its "Set up and govern Cowork" page. Under "Train your team," the item "Design enablement program" leads to the "Plan enablement" resource.